**Q: What do the blue, black, purple and green fonts mean in a workbook built with the lbo-model skill?**

They mark what kind of content each cell holds. The lbo-model skill, Anthropic's leveraged buyout modeling skill in the anthropics/financial-services repository, sets this font color convention:

- Blue (0000FF) marks hardcoded inputs, meaning typed numbers that reference no other cell.
- Black (000000) marks formulas that use operators or functions, such as `=B4*B5`, `=SUM()` or `=-MAX(0,B4)`.
- Purple (800080) marks direct links to cells on the same tab with no calculation, such as `=B9` or `=B45`.
- Green (008000) marks links to cells on different tabs, such as `=Assumptions!B5` or `='Operating Model'!C10`.